**Worked example: choosing roles for a five-person team in a Claude Console organization**

A small company is building a platform on the Claude API and needs to give five people access. An organization role sets what a member may do, and Claude Console organizations have five of them.

- Ines tries out prompts and needs nothing else. `user` gives her the Playground.
- Tomas works in Claude Code. `claude_code_user` covers the Playground and Claude Code.
- Priya builds the backend and handles its keys. `developer` grants the Playground and API key management.
- Omar pays the invoices. `billing` grants the Playground and billing management.
- Lena runs the account. `admin` includes all the permissions above and adds managing users.

These names apply to Claude Console organizations only; Claude Enterprise organizations have another set. Workspaces have their own four roles, which the team picks from when adding workspace members: `workspace_user`, `workspace_developer`, `workspace_admin` and `workspace_billing`.

Because the platform serves end customers, the team also adopts user profiles. A user profile is a one-time registration of an end customer through `/v1/user_profiles`. When a customer's requests are attributed to its profile, a safety enforcement action can apply to that customer rather than to the company's entire organization. A request that carries no profile is attributed to no customer.

Lena first offers an Admin API key for the registration job, but these endpoints don't take one. On the Claude API they accept a Developer API key or a token with the `workspace:developer` scope, and the credential must come from a person or service account holding the developer role or higher. Priya's role qualifies, so the job uses a Developer API key from her.